**`sandbox.filesystem.disabled` (Claude Code setting)**

`sandbox.filesystem.disabled` is a sandbox setting that Claude Code added in version 2.1.216, released July 20, 2026. It let the sandbox skip filesystem isolation while network egress control, meaning control over outbound network traffic, stayed in place. The setting affected only the filesystem half of the sandbox, so using it did not switch off the network controls. Running `claude --version` shows whether an installation is at 2.1.216 or later.